**Decision guide: is CREparser Deal Review the right fit, and is anything needed beside it?**

*Which documents are on the desk?* CREparser Deal Review, a plugin in the Claude marketplace, is meant for commercial real estate deal documents. It applies when the files at hand are leases, loans, offering memoranda, rent rolls (schedules of a property's tenants and rents) or T12s (trailing-twelve-month operating statements).

*What stage is the deal in?* The plugin is described as serving both screening and due diligence, so it is relevant to an early look at a deal and to the closer examination that follows.

*Do leases have to be abstracted?* Lease abstraction, the summarizing of a lease's key terms, is already part of CREparser Deal Review. Its marketplace listing states that CREparser Lease Abstraction is not needed alongside it. A reviewer who adds CREparser Deal Review to Claude therefore has no reason to add CREparser Lease Abstraction just to get leases abstracted.

*Do the numbers have to be traceable?* According to the listing, each figure the plugin reports comes with a citation to the page or cells it was drawn from. That is the listing's own claim, and it matters most when someone intends to check a number against the original document.

For example, an analyst holding a rent roll, a T12, an offering memorandum and a set of leases for one property has documents that all fall within the plugin's stated scope, and CREparser Deal Review alone covers the lease abstraction.